**Does position matter for an assistant message I wrote myself?**

*I'd like to insert my own `assistant` text into a Claude Messages API request. Can it go anywhere in the list?*

Earlier in the conversation, yes. The API accepts earlier `assistant` turns that you authored and Claude never produced. The final slot in `messages` is the exception. An `assistant` message placed last is a prefill: text that Claude continues, with the response holding only the continuation. Acceptance of a prefill depends on the model. Claude 4.5 and earlier models accept one unless the model is retired on your platform, while all other models, `claude-opus-5-6` among them, return a 400 error. An `assistant` message in any other position isn't a prefill.